At a web agency, onboarding notes tell designers to connect to the shared server in Claude Desktop and then find the projects folder themselves. Hiro, who maintains the agency's configuration, wants new sessions to open in the right place.

Claude Desktop 20.12914.0 or later accepts a `startDirectory` field in an `sshConfigs` entry, the key that pre-configures named SSH connections. The field names the folder on the host where new sessions start, and its value begins with `/` or `~/`:

```json
{
  "sshConfigs": [
    {
      "id": "build01",
      "name": "Build server",
      "sshHost": "build01.dev.example.com",
      "startDirectory": "~/projects"
    }
  ]
}
```

A bare `projects` doesn't meet that rule. The default folder also doesn't remove the trust step: users still confirm that they trust the folder, so Hiro's notes should keep that instruction.